Ravi copied his Go code for managing Slack channel entries and renamed it to handle whole Slack workspaces in his university's Claude organization. The create and remove functions no longer compile.

The beta service `client.Beta.Organization.ClaudeTag.SlackWorkspaces` in the Anthropic Go SDK is smaller than its neighbor `SlackChannels`. It has just `Get`, `Update` and `List`, with no `New` and no `Delete`. For a single workspace, Ravi can read and modify the entry by its string `id`:

```go
workspaces := client.Beta.Organization.ClaudeTag.SlackWorkspaces
ws, err := workspaces.Get(ctx, id, anthropic.BetaOrganizationClaudeTagSlackWorkspaceGetParams{})

var params anthropic.BetaOrganizationClaudeTagSlackWorkspaceUpdateParams
// fill params before calling
ws, err = workspaces.Update(ctx, id, params)
```

`Get` calls GET and `Update` calls POST on /v1/organizations/claude_tag/slack_workspaces/{id}. Each returns `*anthropic.BetaClaudeTagSlackWorkspace`, so one variable holds either result. The create and remove functions have no counterpart in this service and come out of the copy.